Water-temperature readings at an aquarium travel from a back-room server to Claude by way of another company's network. A curious developer wants to know whether that company sees the readings, or only that something was sent.

For MCP tunnels on Claude Platform, which connect a workspace to private Model Context Protocol (MCP) servers, Cloudflare provides the outbound transport and acts as a subprocessor for the research preview. It cannot read MCP request or response payloads, so the readings are not visible to it. It does receive four kinds of connection metadata:

- the egress IP address of the host running cloudflared, Cloudflare's tunnel connector;
- a cloudflared host fingerprint;
- connection timing and byte-volume;
- the `*.tunnel.anthropic.com` subdomain assigned to the tunnel.

Anthropic's agreement with Cloudflare restricts how Cloudflare may use this telemetry.